Every Friday, a school principal named Tomás opens a note on his laptop, copies a long block of instructions about where to find his meetings and how to recap them, and pastes it into an AI application. Colleagues have started asking for copies of the note.

Prompts, a building block of Model Context Protocol (MCP) servers, replace that note. An MCP prompt is a pre-built instruction template that tells the model to work with specific tools (functions the server runs) and resources (read-only data for context). "Summarize my meetings", "Plan a vacation" and "Draft an email" are examples.

The user controls prompts, whereas the model controls tools and the application controls resources. The developer who maintains the school's MCP server can turn the note into a prompt, and using it remains up to Tomás and his colleagues.